Could the makers of a trail-guide writing app rehearse customer-paid billing using their own company account? With Linked billing, in beta on the Claude API, they can while the app isn't live. Linked billing lets an organization link to an app and be charged by Anthropic for requests billed to it.

A person on the app's **Test users** list must have the Admin or Billing role in the organization they link. Until the app is live, that may be the organization that owns the app, and the charges are real.

One exception matters. If Anthropic has limited the owning organization to billing customers, a link to that organization works only while the app's status is **Testing**. Once the app is published, requests billed through that link get `linked_billing_required`.